A graduate student named Leila has copied the same call-Claude, run-tool, call-again steps three times in her Python notebook, and questions that need a fourth round break. One loop against the Claude API handles any number of rounds:

```python
def run_conversation(messages):
    while True:
        response = chat(messages, tools=[get_current_datetime_schema])
        add_assistant_message(messages, response)
        print(text_from_message(response))

        if response.stop_reason != "tool_use":
            break

        tool_results = run_tools(response)
        add_user_message(messages, tool_results)

    return messages
```

Here `chat`, `add_assistant_message`, `text_from_message`, `run_tools` and `add_user_message` are helper functions she writes herself, and `get_current_datetime_schema` describes her tool. Each pass records Claude's reply, prints its text, and checks `stop_reason`, which is `"tool_use"` when Claude wants a tool. If it does, the tools run and their results are appended before the next call. Otherwise the loop exits and returns the full `messages` history.